Disk usage on a language-tutoring service's PostgreSQL server jumped after a restore of self-hosted Claude Managed Agents. The on-call engineer finds a leftover database whose name ends in `_upgraded` and is tempted to drop it immediately. Meanwhile, a teammate is asking about lesson sessions from the hours before the restore, which are missing from the running deployment.

Those two things are connected. A restore discards everything that clients wrote since the backup started, but the `_upgraded` database still holds what they wrote between the backup and the restore. It remains on disk until someone deletes it, which is why a restore needs space for two databases.

Deleting `_upgraded` is permanent. The engineer should leave it in place until the team is sure that nobody needs those records, including the sessions that the teammate asked about.